**The Webull Plugin for Claude: An Overview**

Webull appears as a plugin in the Claude marketplace on claude.com, under the tagline "Your Global Multi-Asset Trading & Analysis Powerhouse". The plugin connects a person's Webull account to Claude, and once the two are linked, the user can explore global financial markets through natural conversation.

The subjects open to conversation fall into several areas. On the account side, a user can ask about balances and positions. For market data, the plugin covers real-time quotes, historical price bars, K-line charts, and futures and options data. Research questions can concern analyst ratings and price targets. A user can also manage watchlists. All of this happens without leaving the chat.

The marketplace listing calls the integration Webull MCP and makes a claim about its quality. According to the listing, Webull MCP brings institutional-grade market intelligence to the user by combining real-time data, deep analytics and portfolio visibility with bank-level account security. The stated aim is that users can research, monitor and act with confidence. These descriptions, including "institutional-grade" and "bank-level", are the listing's own wording.

The plugin's capabilities are itemized as tools, each with its own name. Three of them have names that begin with `get_account` and form the account group:

- `get_account_balance`
- `get_account_list`
- `get_account_positions`

The first and third names match the two account subjects that a user can raise in conversation, which are balances and positions.